"Bolta for Social Media checks" is a plugin that appears in the Claude plugin marketplace on claude.com. Its listing sums it up as "Bolta's checks in words" and explains the behavior this way: Claude shows what will happen and waits for the user's yes before anything public, approved, turned down or final in Bolta. The description names four kinds of outcome that call for this pause, and in each case the action in Bolta is held until the user has agreed to it.